Before a regulation is compared with a company's practice, it is broken into separate requirements, each numbered, cited and sorted by type. A duty to tell users something is Notice, and something users can ask for is Rights, which is DSAR-adjacent. Technical or organizational measures fall under Security, while obligations that flow down to processors fall under Vendor. Opt-in and opt-out mechanics are Consent. DPO matters, impact assessments and record-keeping are Governance. These six categories come from the reg-gap-analysis skill in the privacy-legal plugin of Anthropic's claude-for-legal repository.